**Bash or PowerShell for a Claude Code skill's injected commands**

The shell commands that a Claude Code skill injects into its prompt generally go through the Bash tool where bash is available and through the PowerShell tool where it isn't. Two cases depart from that. A skill that asks for PowerShell gets the PowerShell tool, provided that tool is enabled. A skill that demands bash on a machine lacking it fails its invocation outright, with no fallback. A skill states either preference in its frontmatter with the `shell` key, as `shell: powershell` or:

```yaml
shell: bash
```